**How a library gets its Context7 identifier**

Context7, the documentation service that a Claude Code plugin connects to, refers to libraries by its own identifiers; `/vercel/next.js` is an example. Finding such an identifier takes a search, and that same search also reports which versions are available. Within the Context7 plugin, maintained by Upstash and listed in Anthropic's claude-plugins-official repository, the tool that performs this library search and hands back Context7-compatible identifiers together with versions is `resolve-library-id`.